To make your account the only one that can direct-message the bot behind a Claude Code Telegram channel (research preview), you link the account first and lock access second. Linking relies on a pairing code, which the bot sends back after you write anything to it in Telegram; the session must have been started with the `--channels` flag for the bot to answer. In Claude Code, `/telegram:access pair <code>` completes the pairing, and `/telegram:access policy allowlist` applies the lockdown.